**`config.packages` in a listed environment**

`config.packages` is the object that lists an environment's packages in the example response of List Environments (`GET /v1/environments`), a beta method of the Claude API. It has `"type": "packages"` and a separate array for each of six package managers: `apt`, `cargo`, `gem`, `go`, `npm` and `pip`. The example puts `pandas` and `numpy` under `pip` and leaves the other five empty.

```json
"packages": {
  "apt": [],
  "cargo": [],
  "gem": [],
  "go": [],
  "npm": [],
  "pip": ["pandas", "numpy"],
  "type": "packages"
}
```